**Q: Claude gave me search keywords as a JSON string. How do I get them into a list I can loop over in Python?**

Parse the string with Python's `json` module, then read the `"keywords"` property. The Claude Cookbook's Pinecone RAG (retrieval-augmented generation) tutorial, published February 18, 2024 and written for claude-2.1, does it this way:

```python
import json

data = json.loads(keyword_json)
keywords_list = data["keywords"]
print(keywords_list)
```

Here `keyword_json` holds Claude's output. The tutorial's prompt asks for a JSON object with one property, `"keywords"`, whose value is a list of strings. That prompt ends with an opening brace, so the tutorial adds `"{"` back to the front of the completion when it builds `keyword_json`. After parsing, `keywords_list` is an ordinary Python list, ready for one search per keyword.